New to a company that sells a Claude-powered subtitle-translation tool, a developer is told to find real examples to test against and doesn't know where to look.

The examples will be the input set of an eval, which runs a Claude app on each input and grades the output. Two kinds of place are worth asking about. Production transcripts, the highest-fidelity source, tend to live in Datadog, a database, S3 or a logging endpoint; the developer asks where they are kept and whether a sample can be pulled, after confirming that no retention policy or PII problem rules the data out.

Complaints collect elsewhere, so the developer also asks whether a tracker or channel gathers bug reports, support tickets and "this went wrong" examples. The inputs that someone complained about, such as a mistranslated joke that a customer reported, are often the most valuable ones.